A plan that can be opened Monday morning, rather than notes, is what Anthropic says participants should have once the Virtual Claude Workshop ends. Each person gets a guide tailored to them and saved before they walk out. The guide's title is "Your First Week with Claude."